**Q: Am I right that Claude Managed Agents can run in a sandbox on our own infrastructure?**

A: You are. Claude Managed Agents, Anthropic's APIs for building and deploying agents, lets companies bring their own sandbox setup and choose where and how it runs. The sandbox is the isolated environment where the agent's work happens. Anthropic says Managed Agents can operate in a sandbox that the customer controls, and it names two ways to do so: running the sandbox on the customer's own infrastructure, or running it with a managed provider. Anthropic's post of September 28, 2026 said that Managed Agents was available as of that day.